**Respond to a compromised MCP tunnel: the unexplained CA trigger**

"Respond to a compromised MCP tunnel" is the procedure that a Claude Enterprise MCP tunnel needs when a certificate authority (CA) listed on its page stays unexplained. It is the second step. First, work with an Owner through "Revoke an unused certificate", which starts by ruling out an old CA that an install still serves. If that check doesn't account for the CA, the compromise response applies, even when the Owner has revoked the CA.